An operations analyst is used to reports full of part numbers that the shop-floor system spells differently from the business system. This week no files were available and only the live links were read. He asks what a list of unmatched records can honestly contain.

The data-consolidate skill in the Claude for Manufacturing plugin joins plant data on keys such as part number, work order and asset, and sorts the keys that fail to match into eight mismatch classes. In a connector-only run, it tells Claude to join and classify only across the keys that exist on both sides of a connector.

It also tells Claude not to invent MES-shaped mismatches, meaning the kind that an export from the MES (the shop-floor production system) would produce, because the MES file was never there. The analyst's report covers only comparisons that the connected systems support.